`GET https://api.anthropic.com/v1/compliance/activities?limit=1` is the Compliance API call that returns an organization's most recent activity event. The key goes in the `x-api-key` header and must carry the `read:compliance_activities` scope, and the version header is `anthropic-version: 2026-10-21`. On success the JSON object contains `data`, an array of `Activity` records, along with `has_more`, `first_id`, and `last_id`.

```bash
curl --fail-with-body -sS \
  "https://api.anthropic.com/v1/compliance/activities?limit=1" \
  -H "x-api-key: $ANTHROPIC_COMPLIANCE_ACCESS_KEY" \
  -H "anthropic-version: 2026-10-21"
```